**`marketplace.json` and git credentials**

The `marketplace.json` catalog of a Claude Code plugin marketplace has no field for a git token, and Claude Code carries no token of its own. Access to a private marketplace comes from the user's machine. Each time a user adds the marketplace, installs from it or updates it, Claude Code runs `git` locally with interactive prompts turned off and uses whatever credentials are already there. A user without working credentials is not asked to enter any.